**`apply-seccomp: write /proc/self/setgroups` on Ubuntu**

If the shell commands that Claude Code runs under Bash sandboxing fail on Ubuntu with `apply-seccomp: write /proc/self/setgroups`, the remedy is the same one used when AppArmor blocks bubblewrap, a package the sandbox needs on Linux. Weigh the trade-off first: other programs, not just Claude Code, will be able to bypass Ubuntu's user namespace security restriction through bubblewrap for as long as the fix stays installed. That fix is adding an AppArmor profile for bubblewrap.